**A client asked me to optimize their Claude API spend, but the bill is small and nothing looks worthwhile. Should I recommend something anyway so the report isn't empty?**

Report the empty result plainly. On a small bill, "nothing here is worth changing" is a successful finding of a cost review.

The logic is the same as on a large account. A lever such as prompt caching, batch processing or a model change earns an eval cycle only when its maximum saving is more than a small fraction of the bill and would repay the paid runs and effort of validating it. Sometimes none qualifies. Give the client the cost profile, meaning where their tokens go, as the evidence for the empty shortlist.